Getting a specification approved by its owners proceeds one node at a time under SpecSheriff, the Claude marketplace plugin for spec-anchored development: each node is drafted, shown and approved. Drafting or changing a node is one of the occasions that call for the skill describing this way of working with owners. In the plugin, that skill is spec-review.